When a Claude Code dashboard shows terminal usage but nothing from the Code tab of the Claude Desktop app, check how it filters OpenTelemetry data. Local, SSH and WSL sessions from the Code tab identify themselves as `claude-code-desktop` by default, while `claude-code` is the default only for terminal sessions. Both values belong to the `service.name` resource attribute, so a pipeline or dashboard that matches `service.name = claude-code` alone misses the Code tab. Include both values to cover both kinds of session.